**Q: Again and again I get `Claude can't use tools in its working folder` in Claude Code. It isn't a one-off. How do I get unstuck?**

When the message keeps coming back, start a new session in the place that the message suggests. Read the full text before you leave the current session so that you know where to start the next one.

Three Claude Code messages share this recovery:

- `can't be verified and was not run`
- `Claude can't use tools in its working folder`
- `Claude couldn't use a tool in its working folder`

The new-session advice is for the case where one of them recurs, which matches what you describe.